Sandboxed execution, credential isolation and audit logging come built in for teams that want to ship their own defender tools or custom security agents, Anthropic says. Those teams build by way of three routes: the Claude API, MCP and the Agent SDK. Anthropic offers all of this as the Claude Developer Platform, one of the defense options on its cybersecurity page.